**Should the last exchange survive a summary intact?**

A tutoring app on the Claude API may need Claude to see the student's last question and its own last answer exactly as written, even after earlier lessons are condensed. A casual brainstorming bot may be fine with only a digest. Threshold compaction (beta, header `compact-2026-01-12`) handles both needs. The brainstorming bot continues from the summary held in the `compaction` block and nothing else. The tutoring app sets `pause_after_compaction` on its `compact_20260112` edit, which stops the request at the summary so that the recent turns can be placed word for word behind the block.